Before any lesson on groups, connectors or spend caps, Claude Academy's course on deploying Claude Enterprise lists three opening lessons. "Five decisions and the frame" comes first, "Owners and intake" second and "Prerequisites" third. Together they make up the opening part of "Deploying Claude Enterprise with confidence", and that part is named "The plan".